**Q: Two Anthropic organizations, one AWS account, separate EFS buckets. Can they at least share a KMS key and a Terraform folder?**

Neither can be shared. Customer-owned storage in Enterprise Frontier Safeguards (EFS, in beta) lets several buckets live in one AWS account, even when they belong to different Anthropic organizations, but each organization needs a bucket and a KMS key of its own. Each bucket also needs its own Terraform folder, or its own stack if you use CloudFormation.

A setup has three parts: the bucket, the KMS key, and IAM roles. One CloudFormation or Terraform file creates all three together, while with your own tooling you create each of them yourself.